`organization_level_scoped_api_key_required` is an error code in the beta Claude Tag API, sent with HTTP status 403. It is returned when the credential on the request is not a scoped API key that is bound at the organization level. Its details object, `BetaOrganizationLevelScopedAPIKeyRequiredErrorDetails`, carries only the code.

```
BetaOrganizationLevelScopedAPIKeyRequiredErrorDetails
  error_code: "organization_level_scoped_api_key_required"
```